The authentication reference in the Zoom plugin's general skill, kept under `partner-built/zoom-plugin` in Anthropic's knowledge-work-plugins GitHub repository, lists three authentication methods for Zoom APIs and SDKs. OAuth 2.0 gives user-authorized access, where an app acts on behalf of a user. Server-to-Server OAuth is for server-side automation with no user interaction. SDK JWT covers authentication for the Meeting SDK and the Video SDK. The reference says the method depends on the use case.